**A deployment changes the tool list and cached prompts stop matching**

A team ships an update that gives its Claude API assistant one more server tool, then rolls the update back. Both steps invalidate the cached system prompt and the cached messages when the tool in question is web fetch. For prompt caching purposes, enabling web fetch where it was absent and disabling it where it was present are treated alike: each invalidates the system and messages caches.